A doctoral student in history keeps running out of room on her Claude Pro subscription while working through archive transcriptions. Before asking her department to cover something larger, she needs two numbers for the request: what the bigger subscription costs and how much more use it gives her in a week.

The plan she is looking at is Claude's Ultra plan, which was called Max 20x until Anthropic announced the new name on October 30, 2026. Ultra is $200 a month on the web. Its allowance is stated relative to the Pro plan: it includes 10 times Pro's usage every week. Anthropic adds that additional usage limits may apply, so her request should mention that condition alongside the weekly multiple. She can write down $200 a month, noting that this is the web price, and 10 times Pro's weekly usage.